Joining a session in the Zoom plugin's Android Video SDK example involves three named arguments: a session name, a user name and a token. The first two arrive as parameters of the Kotlin function `joinVideoSession`, while the token is fetched inside it, before anything else happens, including SDK initialization. In this example from the partner-built Zoom plugin (anthropics/knowledge-work-plugins on GitHub), the join is written as:

```kotlin
videoSdk.joinSession(
  sessionName = sessionName,
  userName = userName,
  token = token
)
```

The `token` passed there comes from `tokenApi.getVideoSdkToken(sessionName, userName)`, called with the same two names.